Halfway through a test case, a clinical pharmacist who reviews requests for a health plan wants to read what the AI concluded, and on what evidence, before anything moves toward a decision. He needs to know where that work is saved.

In the Prior Authorization Review Skill, part of Anthropic's Claude for Healthcare plugin, the first stage is Subskill 1, Intake & Assessment. It writes its consolidated assessment, including the recommendation, to one file:

```
waypoints/assessment.json
```

A human decision point follows. After the assessment is generated, the professional reviews the AI recommendation and the supporting evidence before proceeding to the decision phase. That pause is where the pharmacist does his reading. The next stage, Subskill 2 (Decision & Notification), then loads the assessment from Subskill 1.